**Managed Agents: I'm reading `agent.message` events and see no citations for my search results. Bug?**

It isn't a bug. In Claude's Managed Agents, `agent.message` events don't include citations. Two more rules apply to `search_result` blocks (the content blocks that carry your own documents with a source and title) in this product. First, they are accepted only in tool results, so you can't place them directly in a user message the way the Messages API allows. Second, set `citations.enabled` to `true` in each block that your tool returns:

```json
{
  "type": "search_result",
  "source": "kb://article-1234",
  "title": "Article Title",
  "content": [{"type": "text", "text": "The retrieved passage."}],
  "citations": {"enabled": true}
}
```